**Q: I'm building my first Zoom web integration, and a cross-account join failed with error 4011. What do I need to change?**

Error `4011` is NOT_ALLOW_CROSS_JOIN, which means the cross-account join was blocked. The Zoom plugin, a Claude plugin for planning, building and debugging Zoom integrations in Anthropic's knowledge-work-plugins repository, covers it in its error-code reference for the Zoom Meeting SDK for Web. The listed solution is "Publish app on Marketplace (see 6.1 ToS)", so the change is to publish your app on Marketplace, with 6.1 ToS as the pointer to read. The code belongs to the 4000-4999 range, which the reference labels connection status.